**Minimal runnable snippet for a role prompt in Python, please. Also, where's the reply?**

With the Anthropic Python SDK, pass the role text as the `system` argument of `client.messages.create`. It sits beside `model`, `max_tokens` and `messages`, while the `messages` list carries the user's turn. This call targets Claude Opus 5.6, whose model ID is `claude-opus-5-6`:

```python
import anthropic

client = anthropic.Anthropic()

message = client.messages.create(
    model="claude-opus-5-6",
    max_tokens=1024,
    system="You are a helpful coding assistant specializing in Python.",
    messages=[
        {"role": "user", "content": "How do I sort a list of dictionaries by key?"}
    ],
)

print(message.content)
```

The reply is in `message.content`. Don't mix up the two meanings of "role" here: the persona that focuses Claude's behavior and tone is the `system` string, and `"role": "user"` marks the question as the user turn.